**Why doesn't my Android phone show the new Claude features?**

*Question:* A coworker and I both use Claude on Android, and she has features that I can't find anywhere in my copy. Did I break something?

*Answer:* An out-of-date app is one thing to check. When the latest features aren't showing up in Claude for Android, the mobile app may need to be updated manually. That update happens in the Google Play Store app: tap the profile icon at the top right, tap "Manage apps & device," tap "See details" under Updates available, and tap "Update" next to Claude for Android. Then open Claude and look for the features again.